Why would a message come back with no text and no attachments? Wen, a data engineer at a publishing house, asks this after her import job fails on a Claude chat: the message body is empty, and her loop over the files breaks because it finds null where it expected something to iterate over.

The Claude Compliance API defines this case for `MessageListResponse`, the object that represents a single message in a chat conversation. When the chat's `deleted_at` is set, `content` is an empty list, and `files`, `generated_files` and `artifacts` are null.

Wen checks the chat and finds that `deleted_at` has a value, which explains the result from `GET /v1/compliance/apps/chats/{claude_chat_id}/messages`. The fields do not all empty out the same way. A loop over `content` runs zero times, since it is still a list, while the other three fields hold null. She adds a null check before reading `files`, `generated_files` or `artifacts`.